Faced with a knockoff mark, a copied image or a product that looks too close, one practice asserts only once filing is probable and the business has approved the fight. Another opens with outreach or a soft letter, stepping up only when ignored or when the commercial impact is real. A third sends cease-and-desist letters early and is willing to file. The ip-legal plugin in anthropics/claude-for-legal labels these Conservative, Measured and Aggressive, and asks the user to choose among them in "Enforcement posture," the 2-3 minute Part 4 of its cold-start interview.